**The problem behind the AI-native SDLC playbook**

Claude Academy's AI-native SDLC playbook starts from a mismatch in pace. Organizations have begun using AI to write code at a speed that the playbook calls unthinkable one year earlier, yet the processes around the code have not changed as quickly. SDLC stands for software development lifecycle, the process that takes software from idea to production, and the playbook covers what changes in each of its six stages.